Claude Cowork and Unified Claude on Linux need three pieces in place before Claude can run commands on your computer. The first is hardware virtualization (KVM). The second is permission to use virtualization, granted by adding yourself to the KVM group. The third is QEMU together with its supporting packages. With unified Claude these are optional otherwise, since tasks run in the cloud. Claude Desktop on Linux is in beta, and Cowork requires a paid plan.